**Which scope lets my Zoom app list a user's PAC accounts?**

Zoom's "List a user's PAC accounts" endpoint has three granular OAuth scopes listed against it, a granular scope being a permission string tied to a specific API endpoint. The mapping appears in `granular-scopes.md`, the OAuth reference file of the partner-built Zoom plugin in the anthropics/knowledge-work-plugins repository, where PAC sits among the Zoom Meeting tables. The three entries are one base scope with no suffix, its `:admin` form and its `:master` form:

```
pac:read:list_pac_accounts
pac:read:list_pac_accounts:admin
pac:read:list_pac_accounts:master
```

Watch the prefix: it is `pac:`, even though the endpoint is grouped with Zoom Meeting.